`step_3_status` is a metadata field in Anthropic's clinical-trial-protocol skill that shows whether the intervention details step has already run. If its value is already "completed" when Step 3 starts, Claude warns the user and presents three options. The second one overwrites protocol Sections 6-7. The prompt is:

```
Warning: Phase 3 appears to be already completed.
Metadata shows: step_3_status = "completed"

Would you like to:
  1. Skip Step 3 and continue to Phase 4
  2. Regenerate Step 3 (will overwrite Sections 6-7)
  3. Exit
```